Planning, building, debugging, writing prompts and reviewing quality are five separate jobs in workflow development, and one Claude Code plugin supplies a specialist agent named for each. The resulting lineup of 5 agents (planner, builder, debugger, prompt writer, quality reviewer) comes with Output.ai, as described in that toolkit's entry in the Claude marketplace.